**An MCP server that turns out to be missing mid-conversation**

Several turns into a session, a developer notices that the agent needs an MCP server it was never given. Publishing another agent version is unnecessary in Claude Managed Agents, which is in beta. The existing session can be edited directly, provided that it is `idle` and that no workflow run remains open. Because the edit reaches only this session, it does not apply to the saved agent. The fields to update are the session's `agent.mcp_servers` for servers and `agent.tools` for tools.